A freelance developer named Tobiah is writing a small helper function for a client's booking system. His first draft accepts only a credential's ID, and he is unsure whether that alone is enough to look the credential up.

It is not. The Claude API's beta Retrieve a Credential endpoint needs two path parameters, and both are strings. `vault_id` is the identifier of the vault that contains the credential. `credential_id` is the unique identifier of the credential being retrieved. The vault comes first in the URL and the credential comes last:

```
GET /v1/vaults/{vault_id}/credentials/{credential_id}
```

Tobiah therefore gives his helper two string arguments and builds the path from them. With the example values from the API reference, the path reads `/v1/vaults/vlt_011CZkZDLs7fYzm1hXNPeRjv/credentials/vcrd_011CZkZEMt8gZan2iYPQfSkw`.